One tool failure in a streamed Claude API turn cannot be answered with an error `tool_result`. With `eager_input_streaming` enabled, the input JSON may be impossible for the Anthropic Python SDK to parse, and the failure occurs while the `tool_use` block is still unfinished, leaving no `tool_use_id` to reply to. Sending the same turn again, with a retry limit, is the remedy. The failure surfaces during event iteration as `ValueError`, so a guard placed around `get_final_message()` alone misses it.

```python
try:
    with client.messages.stream(
        model="claude-opus-5-6", max_tokens=64000, tools=tools, messages=messages
    ) as stream:
        for event in stream:  # ValueError is raised from this iterator
            ...
        response = stream.get_final_message()
except ValueError:
    ...  # re-issue the turn, bounded
```